Not every refused delete in the Claude Compliance API's new projects experience carries a value in `error.details.error_code`. If the project sits outside the only organization where the key may delete, a project or file delete can return a codeless 403, and the cure is a key covering only the organization that holds the project. The response doesn't show that the project still exists, because it can also come once a prior call has deleted it. Recognize it by its first words: `Your API key can delete this kind of`.